Sending a smoke test right after the bucket is attached is off limits in one Enterprise Frontier Safeguards (EFS) situation: the customer uses a key and it isn't attached yet. A linked workspace, bound to one customer's user profile, must stay free of requests of any kind until then. The platform can attach the key later through a separate request, or it can include the key in the bucket-attach request itself.